A billing supervisor at a family practice notices that nearly every visit note records a BMI in the vitals and tobacco status in the social history. She wonders whether an AI coding assistant will attach a quality-tracking code to each of those visits.

The procedure-coding skill in Anthropic's anthropics/healthcare GitHub repository instructs Claude not to. CPT Category II tracking codes, which are four digits followed by F (written ####F), fall under the same rule as quality-reporting G-codes. They are reported when the encounter is part of a quality-reporting workflow, not whenever the data point happens to appear in routine vitals or history. For the quality G-codes (G8-/G9- range), the skill gives the reason: whether they belong on the claim depends on the practice's program enrollment and the payer. A BMI sitting in routine vitals therefore does not justify a Category II code.